Watching an agent's context change from turn to turn takes three readings: how many tokens the model saw, how that count moved since the previous turn, and how the turn split between cache writes and cache reads. The Claude Cookbook's "Cost Optimization on the Claude API" notebook prints the first as a solid bar, the second from `prev`, and the third from `cache_w` and `cache_r`. The Python helper doing this is `context_bar(label, seen, prev=None, cache_w=None, cache_r=None, *, full=180_000, width=44)`, which formats the delta this way:

```python
delta = f" ({seen - prev:+,})" if prev is not None else ""
```